# Glossary: sandbox runtimes and node terms for Claude Managed Agents outside GKE

These terms come up when self-hosted Claude Managed Agents is installed on a Kubernetes cluster other than Google Kubernetes Engine (GKE).

**`platform`.** A value in `cma-values.yaml`, the sandbox chart's values file. It takes `eks` for Amazon EKS, `aks` for Azure Kubernetes Service (AKS), and `generic` for any other cluster.

**Agent Sandbox controller.** All three platforms need the upstream controller, including its extensions, together with a network plugin that enforces NetworkPolicy.

**`runsc`.** On Amazon EKS, the sandbox node group registers gVisor's `runsc` as a containerd handler under the name `runsc`. The chart registers the RuntimeClass `gvisor` against that handler.

**Pod Sandboxing.** The feature that an AKS node pool needs in order to host sandboxes. Try the chart on the AKS cluster before agents take on real work there.

**`cma.anthropic.com/sandbox-node`.** The key that marks sandbox nodes on EKS and AKS alike. The label is `cma.anthropic.com/sandbox-node=true`, and the taint is `cma.anthropic.com/sandbox-node=true:NoSchedule`.

**`aks.networkPolicy`.** The name of the AKS cluster's network policy engine, one of `cilium`, `calico`, or `azure`.

**`runtimeClass.name`.** The value through which a `generic` cluster names its own RuntimeClass, which is for gVisor or another sandboxed runtime.

**`runc`.** The fallback for an EKS, AKS, or generic cluster whose nodes can run neither gVisor nor Kata. A sandbox under `runc` shares the kernel of its node, so it's less isolated.

**`kubernetes/chart/examples/`.** The folder in the release archive that holds a complete values file for every kind of cluster.